Walleye Capital, a hedge fund, builds its evals on the kind of tasks its researchers work on and in the environment they use. The tasks range from routine data analysis to alpha modeling and portfolio optimization. The agent works in a real checkout of Walleye's code and has access to real market data. Frank Corrao, Head of Central Equity Quant Research Engineering at Walleye, said public benchmarks can't tell the firm much "because they don't run against our data, our code, or our conventions."